After finding half-finished client workspaces passed around between teams, a consultancy's administrator wants junior staff to stop sharing their projects. She also hopes the change will pull back what has already been shared.

On the Claude Enterprise plan, the Share projects capability in custom roles controls the ability to share projects with other users, groups, or the organization. Turning it off in the juniors' custom role addresses sharing from then on, provided their member role is "Custom" and none of their other custom roles grants it.

Her second hope isn't met: turning Share projects off doesn't change existing shares, so projects already shared stay shared. A separate limit applies even when the capability is on: the new version of projects (beta) can't be shared.